Looking up templates from inside Claude is served by three tools, named `get_templates`, `get_template_details` and `get_template_metadata`. Counterparty lookups have two, `get_counter_parties` and `get_counter_party_details`, with "counter" and "party" separated by an underscore. Two further tools, `get_key_pointers` and `get_analytics_catalog`, sit in the same list. All seven belong to the SpotDraft plugin in the Claude marketplace.